# Design note: one table for Compliance API activities

**Goal.** Store results from `GET /v1/compliance/activities`, the Compliance API activity feed, in a single table that feeds an internal dashboard.

**Fixed columns.** Activity objects such as `IntegrationUserDisconnected`, `UserLoggedOut` and `MagicLinkLoginSucceeded` have fields in common, and these become the columns.

| Column | Field behavior |
|---|---|
| `type` | Names the activity |
| `actor` | Required; one of several forms, such as `APIActor`, `UserActor` or `UnauthenticatedUserActor` |
| `id`, `created_at` | Optional |
| `organization_id`, `organization_uuid` | Optional and nullable |

Because `actor` varies in form, it is stored whole. The ID, timestamp and organization columns accept empty values.

**Details column.** Fields that belong to one activity type go into a JSON column named `details`. Three types test this design.

1. `managed_organization_setup_completed` records the completed setup of a managed (AWS Marketplace) organization. It adds no fields beyond the common ones, so `details` stays empty.
2. `invoice_collection_method_updated` records a change to the invoice collection method. Its `new_collection_method` field is optional. The values `charge_automatically` and `send_invoice` are examples of what it holds, so the table keeps the string as received and enforces no fixed list.
3. `magic_link_login_succeeded` records a successful sign-in through an emailed magic link. Its optional `auth_method` field states how the user authenticated and can be "magic_link", "unspecified" or null. Activities recorded before the field was introduced may not have it at all.

**Absent versus null.** The `auth_method` case has a missing state as well as a null state. The loader copies a key into `details` only when the activity contains it, which keeps the two states apart.